**Stopping a tool from running during a TypeScript tool run**

When a tool has to go out of service mid-run, the Anthropic TypeScript SDK's beta tool runner can cut it off immediately. Executions already under way complete, but a call waiting in the message being handled is answered with a "not found" error result and never executes. Server tools are the exception: dropping one does no more than inform the model. Pass the tool or its name to `BetaToolRunner.removeTools()`, with `betas: ['inline-tools-2026-09-15']` set on the runner.

```ts
if (database.justDisconnected()) {
  runner.removeTools('query_database');
}
```